Context editing on Claude Platform comes in a server-side approach and a client-side approach, and they differ in both location and method. The server-side approach (beta) runs in the API: it clears specific content from conversation history, and the edit happens before the prompt reaches Claude. The client-side approach is compaction, which runs in the SDK. Compaction generates a summary and substitutes it for the full conversation history.